The scheduled job on a car rental company's build server fails with `401` each time it tries to update Claude's Slack configuration. The developer finds that the environment variable holding the key was renamed, so the job may be sending nothing at all.

The Claude Tag API, a beta available to Claude Enterprise organizations only, authenticates with an Enterprise Admin API key sent in the `x-api-key` header. A `401` has two causes: the header is missing, or the API doesn't recognize the key. The job's requests need both of these headers:

```text
x-api-key: <Enterprise Admin API key>
anthropic-beta: experimental-claude-tag-2026-10-21
```

She should confirm that `x-api-key` is present and holds the complete key. Problems with the kind of key or its scopes show up differently, as a `403`.